**camelCase inside Python subagent definitions (Claude Agent SDK)**

Python habit suggests snake_case for names made of several words, but subagent definitions in the Python Claude Agent SDK follow the wire format instead. To remove tools from a subagent you write `disallowedTools`, and to add MCP servers you write `mcpServers`, exactly as in TypeScript. This camelCase spelling holds for the multi-word fields of `AgentDefinition`. The server name in the example is a placeholder.

```python
from claude_agent_sdk import AgentDefinition

agent = AgentDefinition(
    description="Researches the codebase.",
    prompt="You summarize what you find.",
    disallowedTools=["Bash"],
    mcpServers=["my-server"],
)
```